Turning on CMEK, short for customer-managed encryption keys, is a step that an organization's Anthropic account team performs. While CMEK is off for an organization, the **Encryption keys** section doesn't appear in the Claude Console. The same symptom has two other causes worth checking: **Organization** isn't selected in the dropdown menu at the top of the Data retention page, or the user's role doesn't include the section.